**No design direction, generic result**

Ask for a dashboard with only functional requirements, and a model may settle on familiar, generic visual patterns. The risk comes from missing guidance: Claude Opus 4.5 and Claude Opus 4.6 have strong frontend design skills and can build complex, real-world web applications. Anthropic's prompting guide addresses the gap with a sample system prompt snippet aimed at better, more distinctive design. Users have a name for the bland outcome that the snippet works against, and they call it the "AI slop" aesthetic.